**Does adding reviewers to our EFS bucket mean updating the CloudFormation stack?**

No. Access to transcripts and review files in an Enterprise Frontier Safeguards (EFS) bucket goes in your users' own IAM policies:

- Reading needs `s3:GetObject` under `transcripts/` and the review folders, `s3:ListBucket` limited to those folders by an `s3:prefix` condition, and `kms:Decrypt` on the key.
- Earlier versions also need `s3:GetObjectVersion` and `s3:ListBucketVersions`, with the same limits.
- Writing responses also needs `s3:PutObject` on `review-responses/*`, plus `kms:GenerateDataKey` and `kms:Decrypt` on the key.

Grant nothing in S3 on other folders, because the same key encrypts the retained data. Responses must use the bucket's default encryption; Anthropic cannot read one written under another KMS key.